**The same-name scope conflict warning in Claude Code**

The scope conflict warning appears in `claude mcp list` and `/mcp` when one MCP server name is defined in more than one scope (local, project, or user) with different endpoints. It quotes each endpoint as written, leaving `${VAR}` references unexpanded so a resolved value such as an API key never shows. OAuth sign-ins are stored per endpoint, so a project that loads a different definition needs its own sign-in. Keep the endpoint you want and remove the rest:

```bash
claude mcp remove <name> --scope <scope>
```